Suppose a support team expects to add a new ticket class, or to redefine an existing one, as its product develops. With a traditional machine learning system already in place, making that change is a laborious job that consumes a lot of data. The team would rather avoid extensive relabeling, which is the work of tagging training tickets again under the new scheme. Easy adaptation to new or redefined classes without that effort is a reason to route tickets with Claude.